**Interview guide: screening for Anthropic C# SDK experience**

Each prompt below comes with what a strong answer contains.

**"Describe the shape of a request."** The candidate explains that you build an instance of a `Params` class, pass it to the corresponding client method, and receive the reply deserialized into a C# class. A good illustration is `client.Messages.Create`, with `MessageCreateParams` going in and `Task<Message>` coming out.

**"You made a streaming call through `WithRawResponse`, the prefix that exposes HTTP details. How do you read the items?"** Listen for `Enumerate()`, which deserializes a streaming response to an `IAsyncEnumerable`. The candidate might sketch this, where `client` is an `AnthropicClient` and `parameters` holds the request:

```csharp
using System;

var response = await client.WithRawResponse.Messages.CreateStreaming(parameters);
await foreach (var item in response.Enumerate())
{
    Console.WriteLine(item);
}
```

**"Which setting turns on request logging?"** This is a trick question, since the SDK has no logging option. The expected answer is a middleware written with `Handler.Create()` and assigned to `Handlers` when the client is created.

**"And how would you get traces?"** The application registers the SDK's sources on its OpenTelemetry tracer provider with `AddSource("com.anthropic.sdk.csharp*")`. From then on, each request the SDK sends produces a span. A careful candidate includes the trailing asterisk.

**"The Claude API has something the SDK doesn't support yet. Are you stuck?"** No. The typing is aimed at making the documented API convenient, and the SDK additionally supports working with undocumented or not yet supported parts of the API.